Plugins are the means by which an organization curates the Claude Cowork experience for its users, supplying repeatable workflows that it can govern. An enterprise can seed a private plugin marketplace, which gives users high-value workflows from day one so that they do not start from scratch. Before launch, admins seed that marketplace if applicable, configure distribution policies, and pre-approve plugins. The article "Manage Claude Cowork plugins for your organization" covers the topic.